One configuration change can undo another on Claude Models on Google Cloud (Google managed), because logging and data sharing are distinct settings that both go through `setPublisherModelConfig`. Enabling data sharing for Claude Opus 5.6, which opens prompts and responses to Anthropic, can replace your logging settings if the request doesn't say what it updates. A logging change needs the same care for data sharing to remain on. Name `dataSharingEnabledProvider` in the first case and `loggingConfig` in the second, as the value of `updateMask`.